**If a file ID I stored has passed its expiry, does Claude just skip that document and answer the rest of the message?**

No, the request doesn't go through. A Claude API message that references an expired Files API file fails. In the Anthropic PHP SDK, that applies to a `$client->messages->create()` call containing a block like this once the file has expired:

```php
['type' => 'document', 'source' => ['type' => 'file', 'fileID' => $file->id]]
```

The expiry comes from `expiresInSeconds`, set at upload and unchangeable afterwards. If your application keeps file IDs for reuse, save the `expiresAt` value from the upload result alongside each ID, and upload the content again when that time has passed. Header-free `$client->files` uploads need SDK 0.43.0 or later.